"Plan & Initiate" covers Days 31-60 of the 100-day post-close plan in the value-creation-plan skill from Anthropic's anthropics/financial-services repository. During this phase the strategic plan is finalized and communicated to the organization, the top 3-5 value creation initiatives are launched, development of the add-on M&A pipeline begins, and hires are made for critical gaps. A new reporting cadence is also implemented: weekly flash, monthly review and quarterly board.